`scope_kind` is an optional field of the `claude_insights_report_triggered` activity in the Claude Compliance API feed (`GET /v1/compliance/activities`). It states what the population of a Smart Report, an aggregate analysis of organization usage, was scoped to. Four values exist: `"attribute"`, `"groups"`, `"whole_organization"` and `"unspecified"`. The field can also be null, and it is not set on events that were recorded before the field existed.